**Can I route a Safety Case to the right team from the case object alone?** *We split ownership by workspace and topic.*

The object has fields for both. In Claude Platform's Safety Cases API (beta), a Safety Case carries `workspace_id` and `policy_categories`, such as `["cyber"]`. It also has `organization_id`, `status`, `created_at`, `updated_at`, `enforcement_action`, and `transcripts`, the list of flagged messages. `enforcement_action` can be `null`, as it is in the sample open case `rvc_01Hq3Zt8KpWv5NcR2yLbXs7D`.

Give your routing a fallback owner. Anthropic can add fields, `policy_categories` values, `enforcement_action` types, and close reasons, and your parser should accept any that it hasn't seen rather than fail.